The Kpler MCP connector lets a user put questions about Kpler data to Claude in plain English. The user does not have to write API calls or SQL to reach Kpler's maritime and commodities intelligence. The connector is listed as the Kpler plugin in the Claude marketplace, and the access that it gives Claude is read-only.